A public library's catalog helper gets an upgrade: Claude should reason about vague questions and skip that step on requests that it can answer directly. That behavior is adaptive thinking. The developer turns it on, and each Claude API call returns a 400 `invalid_request_error`:

```text
adaptive thinking is not supported on this model
```

The cause is the model in the request. It offers only extended thinking, and extended thinking is deprecated. The lasting fix is to point the catalog helper at a Claude model that has adaptive thinking. If the library can't switch models yet, extended thinking keeps the helper reasoning in the meantime, as a stopgap until the move. Before picking the replacement, the developer can read `capabilities.thinking.types` from the Models API to see which thinking values each candidate accepts.